**Cross-account roles and per-developer AWS costs in the Claude apps gateway**

An administrator running the Claude apps gateway may need it to use a role in a different AWS account, or may want AWS costs attributed developer by developer. Both needs were addressed in version 2.1.318 of Claude Code, Anthropic's terminal coding tool. That release gave the gateway's `mantle` upstreams a new option for these purposes, named `assume_role`.